**I teach fifth grade, and my principal wants me to run an AI session for the staff. I see two pK–12 courses on Claude Academy. Aren't they basically duplicates?**

No, they have different goals. "AI Fluency for pK–12 educators" builds your own practical AI fluency. It was created in partnership with Teach For America and has 10 lessons and 1 quiz over 3 hours. "AI Fluency for pK-12 Train the Trainer" prepares you to lead AI fluency training for colleagues and gives you a ready-to-run workshop kit, in 4 lessons that take 45 minutes. For the staff session, Train the Trainer is the one that fits. Both are grounded in the 4D Framework: Delegation, Description, Discernment and Diligence.